**`key_hash` in the Access Transparency transparency log**

`key_hash` is the first 4 bytes of SHA-256 over a key's DER `SubjectPublicKeyInfo`, which makes it the first 4 bytes of that key's `fingerprint`. In the Compliance API's Access Transparency transparency log (beta), it is a selector that matches a verifier key to a checkpoint's signature line, and it is not an identity. It also differs from the name-dependent key ID that the base signed-note format defines for Ed25519 keys. Because it covers only the key bytes, it does not change with the log's origin.